**Workspace update failed with a 400. Where's the specific reason?**

Look at `error.details.error_code` in the response body. The Claude API's beta Update Workspace endpoint (POST `/v1/organizations/workspaces/{workspace_id}`) puts its endpoint-specific error codes in that field, with values such as `storage_attach_limit_reached` or `user_profile_not_found`.

The HTTP status alone won't separate the cases, because many codes share status 400. Other codes come with 403, 409 or 503.

Those codes aren't the only possible failures. Update Workspace, like any Claude API method, can also return the general HTTP errors. Write your error handler so that it checks `error.details.error_code` for the endpoint's own codes and also deals with the general errors.